Between service calls, a plumber has little time for messages and doesn't want to be interrupted over a brief hiccup in a design tool. The worked example for the social-content-engine skill, part of Anthropic's small-business plugin, handles one such hiccup quietly. A rate-limit error is Canva's refusal when too many requests arrive too quickly. The first time this happens in a session, Claude waits 60 seconds and retries only the affected candidate, the single design option that failed.

In the sample run for Okonkwo Mechanical, the error arrives at row 4 of the calendar, and the retry succeeds. Nothing is announced to the owner. The example's reason is that a transient spike "costs a minute and no decision." This treatment applies to the first error only; a second one in the same session would stop the run and bring a question to the owner.